**`managed-mcp.json` on a cloud session host**

When `managed-mcp.json`, the administrator's fixed MCP server file, is deployed on the host of a Claude Code cloud session and Claude Code can read and parse it, Claude Code skips the claude.ai connectors and other servers that the cloud host delivers through `--mcp-config`, apart from a few exceptions. A self-hosted runner is one such host. The session gives the user no notice of what was skipped. Claude Code lists the skipped servers in a warning on stderr, and a self-hosted runner records that warning at the `debug` log level.